The `/onboarding` skill of Anthropic's HR plugin (`human-resources`, in the GitHub repository anthropics/knowledge-work-plugins) has instructions for a knowledge base connector and for a calendar connector. If a knowledge base is connected, it tells Claude to link relevant onboarding docs, team wikis and runbooks, and to pull the team's existing onboarding checklist to customize. If a calendar is connected, it tells Claude to create Day 1 calendar events and Week 1 meeting invites automatically.